**FAQ: reading `input_transformations` from a streaming Claude API client**

*My streamed `claude-opus-5-6` response has no top-level JSON body. Where is the array?*
Look in the first place the message object appears: the `message` inside the `message_start` event. One exception applies. After a mid-stream fallback, the final `message_delta` event carries the version that counts, so use that one.

*Why don't I see the array at all?*
It needs the beta header `anthropic-beta: thinking-binding-controls-2026-08-01` and a model that supports thinking. With both, `input_transformations` sits beside `usage`, and each entry has a `type`, a `path`, and a `reason`.

*It's there but empty. Is that good?*
An empty array says that no thinking block was dropped and no invalid block was let through on that request.

*Which entries point to a bug in my code?*
Those with reason `prefix_binding_mismatch`: the content ahead of a thinking block no longer matches what the block recorded. Type `thinking_dropped` means the API removed the block. Type `thinking_mismatch_allowed` means Claude read it unchanged and you pay for it. That second type shows up only on some models, and only when `thinking.block_binding.prefix_mismatch_behavior` is unset.

*I switched models and got `model_binding_mismatch`. Should I strip old turns?*
No. That `thinking_dropped` entry says the current model can't read blocks from the model that wrote this one. There is nothing for you to repair, and you should keep sending the whole conversation.

*And `organization_binding_mismatch`?*
A different account produced the block, so the API dropped it. This one isn't yours to fix either.

*What about a value that isn't on this list?*
Ignore any entry whose `type` or `reason` is unfamiliar.